`ArnLike` is the condition that stays when you open a customer-managed encryption key (CMEK) to every workspace in your AWS account on Claude Platform on AWS. Delete the `StringEquals` entry, and the encrypt and decrypt statement is left with:

```json
"Condition": {
  "ArnLike": {
    "aws:SourceArn": "arn:aws:aws-external-anthropic:*:<AWS_ACCOUNT_ID>:workspace/*"
  }
}
```

The sample policy keeps `StringEquals` with compartment IDs listed, which limits encryption and decryption to those workspaces.